**Code review: summarizing stored subagent results**

The pull request summarizes saved results of the `Agent` tool in the TypeScript Agent SDK, some of them recorded by older versions.

```typescript
function summarize(out: any) {
  return {
    branch: out.worktreeBranch.trim(),
    frames: out.toolStats.frameCount,
    thinking: out.usage.output_tokens_details.thinking_tokens,
  };
}
```

**Drop `any`.** Output types for built-in Claude Code tools are exported from `@anthropic-ai/claude-agent-sdk/sdk-tools` and describe the data each tool really returns. `AgentOutput` would have flagged all three lines.

**Worktree fields are conditional.** `worktreePath` locates the subagent's isolated worktree if Claude Code kept it. `worktreeBranch` is present when Claude Code created that worktree with git.

**`toolStats` is optional, and so is `frameCount`.** Its other members are `readCount`, `searchCount`, `bashCount`, `editFileCount`, `linesAdded`, `linesRemoved` and `otherToolCount`.

**Thinking tokens need two guards.** The number is the share of the final request's output tokens spent on thinking. Every level is optional, and `output_tokens_details` requires TypeScript SDK v0.3.228 (Claude Code v2.1.228) or later.

**Old records have gaps.** Before v2.1.207 the published type lacked `worktreePath`, `worktreeBranch`, `citations`, `toolStats.frameCount` and the usage fields `inference_geo`, `speed` and `iterations`. It also typed `service_tier` as `"standard" | "priority" | "batch"`, which is now `string | null`. Any field marked optional can be absent on results that earlier versions recorded.

```typescript
import type { AgentOutput } from "@anthropic-ai/claude-agent-sdk/sdk-tools";

function summarize(out: AgentOutput) {
  if (out.status !== "completed") return null;
  return {
    branch: out.worktreeBranch,
    frames: out.toolStats?.frameCount,
    thinking: out.usage.output_tokens_details?.thinking_tokens ?? 0,
  };
}
```